Eight tools let an AI assistant work with Mozilla Firefox over a local Model Context Protocol (MCP) connection. Five concern tab management: `open-browser-tab`, `close-browser-tabs`, `get-list-of-open-tabs`, `reorder-browser-tabs` and `group-browser-tabs`. History is covered by `get-recent-browser-history`, webpage text by `get-tab-web-content`, and page search by `find-highlight-in-browser-tab`. All eight belong to Firefox Control, a plugin in the Claude marketplace, which requires explicit per-domain user consent before accessing webpage content.